Right after a paused turn is the one spot explicitly ruled out for changing Claude's tools mid-conversation, and the usual placement rules for mid-conversation system messages apply as well. In a permitted position, the change holds from that point in the Messages API conversation onward. It can arrive alone or alongside a written instruction in `text` blocks, so no second message is needed. The carrier for this beta feature, which requires a beta header and a supported model such as `claude-opus-5-5`, is the `content` array of a `role: "system"` message holding `tool_addition` or `tool_removal` blocks.